Penetration testing under the Anthropic Cyber Defender Program Requirements (version 1.0, effective November 16, 2026) applies to Offensive Constrained Offerings and to Defensive Constrained Offerings operating under a data retention exemption. The tester is a qualified independent third party or an internal red team independent of the team that builds the offering. Anthropic provides the scope, which expressly includes attempts to obtain unconstrained model access. All High and Critical vulnerabilities must be remediated before general availability of the offering or of any material change to it. Before general availability, the customer gives Anthropic the executive summary, all in-scope findings and evidence of remediation.